The weather service that Hana's delivery-planning helper depends on sometimes fails to answer. She is writing the helper in Rust for use from Claude for Desktop, and she wants those moments reported as a failed lookup with a readable reason.

Her helper is a Model Context Protocol (MCP) server built on the `rmcp` crate, where each tool (a function the LLM can call) returns `Result<CallToolResult, ErrorData>`. The MCP Rust weather server tutorial (revision 2026-07-28) reports a failed upstream request with `CallToolResult::error` wrapped in `Ok`, and the MCP client receives that as a tool failure:

```rust
let Ok(forecast_data) = make_nws_request::<ForecastResponse>(&forecast_url).await else {
    return Ok(CallToolResult::error(vec![ContentBlock::text(
        "Unable to fetch detailed forecast.",
    )]));
};
```

`make_nws_request` is the tutorial's own helper that fetches a URL and parses the JSON. The `let ... else` form returns early when it fails, and `ContentBlock::text` carries the message.